A Windows device running Claude Desktop can keep an SSH remote session host on the app's built-in SSH client because the device has only ever reached that host with the built-in client. An administrator who wants such hosts on the OpenSSH client needs a usable OpenSSH client on the device and one successful connection made while `sshTransport` is set to `system-openssh`. After that single success, past use stops holding any host on the built-in client, and deleting the `sshTransport` value later doesn't bring that effect back.